Software development 10-100x faster, 90-97% of client code written by Claude, and project timelines cut from months to weeks: these figures come from Anthropic's Claude Platform case study on Headstart. They describe what that AI-native software development company achieved with Claude, which it uses by default for most coding tasks and adopted fully once Claude 3.5 Sonnet came out.